Jonas maintains a small documentation site. He rolled his project back to an earlier checkpoint in Claude Code, meaning an earlier point in the session to which code can be restored, yet three new pages that Claude wrote afterward are still in the folder. On screen is the line `Kept N files created since then, because a restore failed`, with a number in place of `N`.

That line explains the leftovers. Because a restore failed, Claude Code left in place the files that Claude created after the checkpoint. What happens to them is now up to Jonas. If he doesn't want those files, he deletes them himself; if some are useful, they are still there to keep. He removes two of the pages by hand and holds on to the third.